**Quickest way to open a file from the Claude Desktop Code tab in VS Code, or grab its path?**

Right-click the file path. That works in the chat, the diff viewer, and the file pane, and the context menu offers these choices:

- **Open in** launches the file in an editor you have installed, such as VS Code, Cursor, or Zed.
- **Copy** opens a submenu where you pick **Absolute path**, **Relative path**, or **Filename**.
- **Attach as context** includes the file with your next prompt.
- **Show in Finder** (macOS) or **Show in Explorer** (Windows) opens the folder that contains the file.